When finished work needs to be staged, described in a commit message, put on a new branch or submitted as a pull request, those git steps can be left to Claude Code, Anthropic's coding assistant. For example, this command asks it to commit the current changes with a meaningful message:

```bash
claude "commit my changes with a descriptive message"
```

Teams that want code review and issue triage automated in their CI pipeline have two integrations to choose from: Claude Code supports GitHub Actions and GitLab CI/CD for that purpose.